A bike-rental company set up federation for its Terraform pipeline so that runs would no longer depend on a long-lived secret, yet every run still authenticates the old way. The runner image exports `ANTHROPIC_AUTH_TOKEN` from an earlier experiment, and that variable outranks federation.

The Anthropic Terraform provider takes the first credential it finds and ignores the rest. It looks in this order:

1. `profile`, `api_key`, or `auth_token` in the provider block
2. `ANTHROPIC_API_KEY`
3. `ANTHROPIC_AUTH_TOKEN`
4. The profile that `ANTHROPIC_PROFILE` names
5. The federation environment variables
6. The active profile

Federation variables sit fifth, so all four earlier sources must be empty before the provider reaches them. The team removes `ANTHROPIC_AUTH_TOKEN` from the image, confirms that `ANTHROPIC_API_KEY` and `ANTHROPIC_PROFILE` are unset, and checks that the provider block names no credential of its own.